Access to the server's URL is all a person needs to use a Claude custom connector under one particular authentication choice. A custom connector links Claude to a remote MCP server that the Connectors Directory doesn't list, and its settings are chosen when it is added. The choice that opens the connector to anyone with access to that URL is called **No sign-in** in the **Add custom connector** dialog.